**Why would Claude write "the Evidence column" on a worksheet when "the box on the right" is simpler?**

Anthropic's `k12-lesson-differentiation` skill, in the `anthropics/k12-teacher-skills` repository, uses exactly that pair as its example. Its accessibility rule, written on the assumption that the pages get photocopied, says meaning must never rest on position alone, just as it must never rest on color or decoration alone. "The box on the right" identifies a space only by where it sits. "The Evidence column" identifies it by name, so the words carry the direction. The skill tells Claude to point students to a named element like that and never to a spot described only by its location.